**Q: When I note a to-do in my personal Claude Tag channel, does it matter whether I paste a link?**

It matters whenever the work sits somewhere Claude can look. Your own Claude Tag channel (a Slack channel with just you and Claude) runs with the connections an admin set up for it, such as GitHub or an issue tracker. If the commitment lives in one of those, add the link to your note. A pull request review you owe is the typical case: with the link, Claude can check the pull request before treating the item as done. Tell it to do so in your scheduled sweep with "Check anything linked before calling it done." To see what the channel can reach, ask:

```text
@Claude what can you access from this channel?
```